**I'm fairly sure the Aleph plugin for Claude only reads from an ERP. Our headcount numbers live in the HR system and our pipeline is in the CRM, so it wouldn't cover us, would it?**

That's mistaken, going by Aleph's own Claude Marketplace listing. It says Aleph plugs Claude into "a governed source of truth for clean, structured cross-system data from 200+ integrations". The examples it names are ERP (enterprise resource planning), CRM (customer relationship management), HRIS (human resources information system), spreadsheets and data warehouses, followed by "and more". Your HR system and CRM therefore fall into categories the listing covers. The 200+ figure is the listing's claim, and those examples are categories of system, so confirm that your particular products are among the supported integrations.